The HIPAA configuration, an organization setting on Claude Enterprise plans for organizations that handle protected health information (PHI) and have a Business Associate Agreement (BAA) with Anthropic, doesn't apply to Claude Desktop on third-party platforms. Administrators of such third-party deployments start from Anthropic's Legal and compliance page rather than from the steps that prepare computers for Cowork (local mode), the local Cowork sessions in Claude Desktop.